A spreadsheet-formula debugger is being benchmarked on two models side by side: Claude Opus 5 and Claude Opus 5.6. The team sends identical request bodies with only the model name changed and assumes the comparison is even.

It is not, because neither body sets effort. With no `output_config.effort`, Claude Opus 5 runs at `high`, while Claude Opus 5.6 runs at `medium`. Claude Opus 5.5 and Claude Sonnet 5.6 also default to `medium`. On those three models thinking is always on, and effort is the setting that controls its depth.

To run the Claude Opus 5.6 side at the same named level, the team states it in the Messages API body:

```json
{
  "model": "claude-opus-5-6",
  "max_tokens": 16000,
  "output_config": {"effort": "high"},
  "messages": [{"role": "user", "content": "Why does this SUMIF return 0?"}]
}
```